# Fit between an embedding model and its material

An embedding model turns text into numerical vectors whose similarity can be measured. How well it does so for a given collection depends partly on its training. When choosing a provider for a Claude application, consider the size of the training dataset and its relevance to your domain, since more data or more domain-specific data generally gives better in-domain embeddings. Customization is a related factor: continued training on private data, or specialization for a very narrow domain, can help with unique vocabularies. Inference performance, meaning lookup speed and end-to-end latency, is a third factor and is particularly important in large-scale production deployments.

Two model families from Voyage AI by MongoDB show different kinds of fit.

The first fits a type of content. `voyage-code-4` is the latest-generation text embedding model optimized for retrieving code and for agentic coding applications, and `voyage-code-3` is its previous generation. It has a 32,000-token context length and returns 1024 dimensions by default, or 256, 512, or 2048. With the `voyageai` Python package it is called through `embed()`:

```python
import voyageai

vo = voyageai.Client()
snippets = ["def add(a, b): return a + b"]
result = vo.embed(snippets, model="voyage-code-4", input_type="document")
```

The second fits the structure of a document that is divided into chunks, or smaller passages. `voyage-context-4` and the previous-generation `voyage-context-3` give each chunk a vector that captures the whole document's context, so you do not add metadata manually. `voyage-context-4` is optimized for general-purpose and multilingual retrieval quality. Both models require `contextualized_embed()` in place of `embed()`, and both offer dimensions of 1024 (default), 256, 512, or 2048.